A Claude API federation rule for GitHub Actions can identify a repository and its owner by numeric ID. With the Anthropic Terraform provider, declare string variables such as `github_repository_id` and `github_repository_owner_id`, then assign them to the rule's `repository_id` and `repository_owner_id` claims. One GitHub CLI call, run with your own repository's full name, supplies both, with the repository ID first and the owner ID second:

```
gh api repos/example-org/research-agents --jq '.id, .owner.id'
```